**I assumed `accumulator.message()` in the Claude Java SDK would hand me whatever had arrived so far. I stop reading the stream early and it throws an exception instead. Bug?**

That is the expected behavior. `MessageAccumulator` builds the final message from streaming events, and its `message()` method throws unless the stream was read to its end. Stopping early therefore gets you an exception, as does calling the method while events are still unread.

Consume all the events first and ask for the message afterwards:

```java
MessageAccumulator accumulator = MessageAccumulator.create();
try (StreamResponse<RawMessageStreamEvent> streamResponse = client.messages().createStreaming(params)) {
    streamResponse.stream().forEach(accumulator::accumulate);
}
Message message = accumulator.message(); // throws unless the stream was read to its end
```

On a code path that abandons the stream partway, skip the `message()` call.